`setup.skip` is changed temporarily when you use Argo CD to correct a Claude Enterprise MCP tunnel domain or ID. At the start, turn off automated sync, record the current `setup.skip` value, and set it to `false`. The last step of the whole correction reverses this: return `setup.skip` to the recorded value and turn automated sync back on. For a research preview tunnel, the procedure applies only on release 3.0.0 or later.